**Worked example: escalating an SSO login loop**

Suppose a support agent is using the customer-escalation skill from Anthropic's customer-support plugin. The command's form is `/customer-escalation <issue description> [customer name or account]`, and the customer name or account may be omitted. The agent types one of the skill's own usage examples:

```
/customer-escalation SSO login loop affecting all Enterprise customers
```

**Understanding the issue.** The skill's first step tells Claude to determine five things. Two can be read from the command: what is broken is single sign-on (SSO) login, which loops, and who is affected is a segment, the Enterprise customers, rather than one named customer or all users. Three remain open: how long the problem has lasted, what has been tried, and why it should be escalated now. Before going further, Claude is to confirm against the skill's "When to Escalate vs. Handle in Support" criteria that escalation is warranted.

**Measuring business impact.** The skill asks for the impact to be quantified on five dimensions. For this case they become concrete questions:

- Breadth: How many customers or users hit the loop, and is the number growing?
- Depth: Are they blocked or only inconvenienced?
- Duration: How long has this been going on?
- Revenue: Is ARR (annual recurring revenue) at risk, or are pending deals affected?
- Time pressure: Is there a hard deadline?

**After the brief.** Once the escalation brief is written, the skill tells Claude to offer follow-on actions. It can propose posting the brief in a chat channel for the target team, sending the customer an interim response, setting a follow-up reminder, or drafting a customer-facing update on the current status.